**What's the "knowledge wiki" sample for, and when would I reach for it?**

It targets the case where many questions get asked about one document corpus, for example a collection of product manuals that people query again and again. The knowledge wiki quickstart for Claude Managed Agents (beta) works in two phases. First, it distills the corpus into a knowledge wiki, and it does that step one time. After that, repeated questions are answered from the wiki at a fraction of the cost.

Reach for it when the questions keep coming against the same body of documents. The code is in the `managed-agents/knowledge-wiki` folder of the `anthropics/claude-quickstarts` GitHub repository.